**"Discover startups earlier, research them faster"**

Earlier discovery of startups, faster research on them and acting with confidence are the three outcomes promised by one listing in the Claude marketplace on claude.com. It presents the product as a research agent, powered by AI, that sits inside the user's workflow. The product is Harmonic, and these outcomes are claims made by the Harmonic listing itself.